# Design note: what survives when a Claude Code background session's process restarts

**Context.** Each background session in Claude Code is a process hosted by the supervisor, a background service. Processes get replaced over a session's life. After an auto-update, for instance, the supervisor restarts onto the new version and moves idle sessions across in the background. Long-running helpers should be chosen with that in mind.

**When the process stays up.** The supervisor leaves it running while the session is working, paused on a permission prompt or other dialog, or attached. Running subagents, workflows, monitors and MCP tasks count as work, as does a pending session-scoped scheduled task like a `/loop` wakeup. To confirm the kind of session, run `/status` and read the `Session kind` row: `background job · attached` or `background job · unattended` for a background session, according to whether a terminal is attached, and `interactive` otherwise.

**When the process stops or restarts.**

| Work started in the session | Outcome |
| :- | :- |
| Background shell commands Claude started | Carry over to the next process |
| Background subagents Claude started | Carry over to the next process |
| Dynamic workflow | Continues only when Claude relaunches it |
| Running monitors | Stop with the process |
| Shell commands a subagent started | Stop with the process |

**Consequences.** A build that Claude itself launched as a background shell command outlives a restart, while the same build launched by a subagent does not.

**Cleanup.** Deleting the session stops the commands and subagents that carried over. Where no handoff is wanted, set `CLAUDE_CODE_DISABLE_BG_EXIT_HANDOFF` to `1`, and the session's process stops the commands it started instead of passing them on.